Nadia, a department head, wants one month of spend on a legal-drafting skill broken down by person. Her assistant planned to fetch each day and add the results, but one call to the Claude API's Get Skill Usage endpoint does it (Claude Enterprise plan, API key with `read:analytics`):

```http
GET /v1/organizations/analytics/skills?starting_date=2026-07-01&ending_date=2026-08-01&group_by[]=user_id
```

Both `estimated_overage_spend` and `attributed_list_price` are addable across days, so this date-range rollup returns the window's sum. With `group_by[]=user_id`, each row's `estimated_overage_spend` is that user's own attributed spend.

The per-person rows may add up to less than the skill's ungrouped figure for the same dates. On `group_by[]` and `filter[]` requests, spend attributed to a member–skill pair with no counted usage on that day is excluded, which can lower both amounts. For the skill's overall figure, Nadia should use an ungrouped, unfiltered request.